**Which models can advise a Claude Mythos 5.2 or Claude Fable 5.2 executor? Do the families have to match?**

The families can mix, but the version must be 5.2. With the advisor tool, which is in beta, the executor is the model handling your request and the advisor is the model it consults. A Claude Mythos 5.2 executor accepts Claude Mythos 5.2 or Claude Fable 5.2 as its advisor. A Claude Mythos 5.1 or Claude Fable 5.1 advisor returns a 400 error.

For a Claude Fable 5.2 executor the choices are identical: set the advisor's `model` to `claude-fable-5-2` or `claude-mythos-5-2`. Make that change in new conversations. It edits `tools`, so sending earlier thinking blocks back afterward fails the prefix check, which catches mid-conversation edits.